`session.error` is the Claude Managed Agents event (beta, Claude API) indicating that a problem occurred during session execution. Its `error` field is an object that takes one of 20 variants. Variants such as `unknown_error` and `model_overloaded_error` carry a `type`, a human-readable `message` and a `retry_status`. The `retry_status` object tells the client what to do next, and its type is `retrying`, `exhausted` or `terminal`. Errors alone can be listed like this:

```
GET /v1/sessions/{session_id}/events?types[]=session.error
```